The 1Password connector, which lets Claude Duet sign in to sites with a user's saved 1Password logins, is in early access with the Claude Duet research preview. Its listing in the Claude marketplace directs users to join the Claude Duet waitlist to get access. The waitlist address is https://claude.com/product/claude-duet.